**I assume an impact assessment from the ai-governance-legal plugin always comes out in one fixed Anthropic template. True?**

No. The `aia-generation` skill in Anthropic's claude-for-legal repository tells Claude to write in your team's own format. During cold-start, the plugin's first-run interview, it learns a structure from your seed impact assessment, a reference document your team supplies. If that structure is present in the practice profile (`~/.claude/plugins/config/claude-for-legal/ai-governance-legal/CLAUDE.md`), the instruction is to use it. The stated reason is that the new assessment should look like the other assessments the team produces. A default structure applies only if no seed structure was captured.